**What does the JSON look like when I retrieve a Message Batch from the Claude API?**

Here is an example 200 response from `GET /v1/messages/batches/{message_batch_id}`:

```json
{
  "id": "msgbatch_013Zva2CMHLNnXjNJJKqJ2EF",
  "archived_at": "2024-08-20T18:37:24.100435Z",
  "cancel_initiated_at": "2024-08-20T18:37:24.100435Z",
  "created_at": "2024-08-20T18:37:24.100435Z",
  "ended_at": "2024-08-20T18:37:24.100435Z",
  "expires_at": "2024-08-20T18:37:24.100435Z",
  "processing_status": "in_progress",
  "request_counts": {
    "canceled": 10,
    "errored": 30,
    "expired": 10,
    "processing": 100,
    "succeeded": 50
  },
  "results_url": "https://api.anthropic.com/v1/messages/batches/msgbatch_013Zva2CMHLNnXjNJJKqJ2EF/results",
  "type": "message_batch"
}
```

That example has ten top-level fields. Five hold timestamps: `archived_at`, `cancel_initiated_at`, `created_at`, `ended_at` and `expires_at`. The others are `id`, `processing_status` (here `"in_progress"`), the `request_counts` object, `results_url`, which is the URL you request to access the batch's results, and `type`, whose value is `"message_batch"`.